Which address should a labeling tool call? The lone developer at a regional museum group is asking this while building a small web app that shows curators which exhibition each Claude project belongs to. Until now the answer lived on sticky notes and in project names.

These labels are project tags: a tag key, such as "exhibition", with a value on each project. The Claude Admin API manages them, and every path for this feature sits under one base URL:

```text
https://api.anthropic.com/v1/organizations/apps
```

The feature is in beta, so the app's requests use the beta header `ce-project-tags-2026-10-09`. The developer can keep the base URL and the header value in one configuration file and append each path to the base. Listing the tag keys, for example, is `GET https://api.anthropic.com/v1/organizations/apps/project_tag_keys`.